**Audit guide: finding history trimmers in a Python codebase**

Before moving a Claude API application to a model that runs the preserved-thinking prefix check, such as Claude Fable 5.1, search for code that shortens `messages` on the client. The check compares the conversation before each replayed `thinking` block with what the block's signature recorded, and trimming changes that conversation.

Three shapes are worth searching for:

```python
messages = messages[-N:]                                # A
messages = [summarize(messages[:-k])] + messages[-k:]   # B
messages = messages[:1] + messages[-k:]                 # C
```

Shape A, along with anything named keep-last or window size, leads to `rolling_truncation`. Shape B, where `summarize` is the application's own helper, leads to `tail_kept` or `compaction_summary`. A summary that the conversation record can't see is reported as `tail_kept`. Shape C is keep-first truncation and also reports as `tail_kept`.

For each hit, ask whether the application can adopt the `compact-2026-09-04` beta.

**With the beta.** On-demand compaction becomes available, and thinking in the turns kept behind an on-demand compaction block verifies. Shape A needs more than the beta, because a window that only drops turns does not qualify. It has to summarize them.

**Without the beta, keeping the code.** Thinking in the retained turns has no way to verify. Two treatments give the same result. One is to send `drop_block`, the `prefix_mismatch_behavior` mode that discards a failing block, starting at the compaction and continuing afterward. The other is to remove that thinking in the harness, deterministically and with a record of the strip.

Two conditions apply to the second path. Never strip while a tool round is in progress. Measure what the lost reasoning costs, then write the decision down.